# Questions developers ask about working faster in Claude Code

**The permission prompts slow me down on routine edits. Can I reduce them?**

Switch to the acceptEdits permission mode. Permission modes set how much Claude may do without asking, and in acceptEdits both file edits and common filesystem Bash commands, `mkdir`, `mv` and `cp` among them, proceed with no prompt.

**Does acceptEdits let Claude run any shell command?**

No. For shell commands beyond the common filesystem ones, Claude still checks with you first.

**Am I stuck with a mode after I pick it?**

Shift+Tab cycles through the modes, so you can change whenever the task calls for more or less caution. Most work happens in default, acceptEdits or plan, although those three are not the only modes that exist.

**What if Claude's edits head in the wrong direction?**

Use `/rewind`. It takes the conversation back to an earlier point and rolls back the file changes Claude made along the way, which spares you from repairing a bad path by piling more fixes on top.

**How do I reach the rewind menu?**

Type `/rewind` or hit Esc twice, then select the point you want to return to.

**Do I have to enable checkpointing beforehand?**

You don't. Checkpointing is automatic, with nothing to configure.

**Jumping between my editor and the terminal costs time too. Is there an alternative?**

The same agent runs inside VS Code as an extension and inside JetBrains as a plugin, with the same model and features. Search "Claude Code" in your editor's extension marketplace and install it.